A product engineer named Hana is registering her team's Zoom chat app and must tell Zoom where to send people after they authorize it. She has entered one address and wants to know whether that is enough.

It is not. The Team Chat setup guide in the Zoom plugin, from Anthropic's knowledge-work-plugins repository, marks two fields as required for a Zoom General App. The OAuth Redirect URL is the app's OAuth callback endpoint, and the guide gives examples for local development and production:

```
http://YOUR_DEV_HOST:4000/auth/callback
https://yourdomain.com/auth/callback
```

The second field, OAuth Allow Lists, holds all URLs that Zoom should accept as valid OAuth redirects. An entry can be a complete URL, such as `https://subdomain.domain.tld/path/oauth/callback`, or a base URL, such as `https://subdomain.domain.tld`. Hana fills in both fields.